**What `--approve-harness` covers, and what it does not**

Running the `/claude-api hillclimb` eval runner with `--approve-harness` marks the user's approval of the harness files as they stand. Those files are the runner script, grader and executed files listed in `_state.json.harness_paths`. If any listed file has changed since the user last ran with that flag, the runner refuses to start, so an unreviewed edit to a Claude app's eval appears as a stopped round rather than a silently different measurement. The gate has a limit: it detects changes only in the files it digests. The boundary itself is the session allowlist for the runner command.